# Troubleshooting: setup fails with its token on Docker Compose (MCP tunnels, Claude Enterprise)

**Symptom.** The setup component of an MCP tunnel install on Docker Compose has no setup token, or it failed with the one supplied. The setup token is the credential that setup uses for tasks such as adding its certificate authority (CA) to the tunnel.

**Applies to.** For a research preview tunnel, this fix holds only on release 3.0.0 or later.

**Fix.** An Owner (Owner or Primary Owner) opens the tunnel's page from **Organization settings > Tunnels** in claude.ai and creates a token under **Setup tokens**. On the first host, go to the deployment directory, run the following, and paste the token when prompted:

```bash
(
  printf 'Setup token: '; read -rs API_TOKEN; echo
  export API_TOKEN
  docker compose run --rm -T -e API_TOKEN setup </dev/null
)
```

Success shows as a log ending in `init completed successfully`. The run writes setup's CA and the proxy's server certificate to `data/`, and a CA already present there is kept.

**Mistakes to avoid**

* **Clearing `data/` for a clean start.** The directory can hold a CA that is already on the tunnel, so leave it in place. The same rule covers the `mcp-tunnel` Secret on Helm and Argo CD.
* **Running setup on an added host.** An added host uses its first host's CA. Setup there can add a second CA to the tunnel and replace that host's certificate.

**When no token is involved.** If setup needs no token, as with your own CA, and you didn't get a new one, the whole command is:

```bash
docker compose run --rm -T setup
```

**If it still fails.** When the new token produces the same failure, contact your Anthropic account team.